# Design Note: Designing MCP Features for Unequal Participants

**Context.** The Model Context Protocol (MCP) runs across clients, servers and models whose sophistication varies widely. A feature designer cannot assume that every participant is equally capable.

**Preferred behavior.** The design principle "interoperability over optimization" addresses this directly. Given one feature that degrades gracefully and another that functions only when all participants match in capability, MCP favors the first.

**Mechanism.** Capability negotiation turns that preference into something concrete. Each participant declares what it supports, and the protocol adapts to those declarations instead of making assumptions. A designer drafting a feature should therefore ask what happens when the other side does not support it.

**Implementer friction.** A related principle, "pragmatism over purity," applies when the theoretically correct design is hard to implement. MCP makes practical tradeoffs in service of adoption and usability, and it does not chase theoretical elegance at the expense of real-world utility. When a "correct" design creates friction for implementers, MCP considers whether a "good enough" design would serve the ecosystem better. The acknowledged price is some inconsistency, some historical accidents, and some decisions that might be made differently with hindsight.

**When the two disagree.** Imagine two drafts of a feature. One degrades more gracefully but creates friction for implementers, and the other is easier to adopt but depends more on participants being equally capable. No fixed order of priority decides between them. MCP does not rank its design principles; when two conflict, they are weighed against each other.